Supplying the opening of Claude's response in a request switches thinking off for that request, on models that accept such a prefill. Assistant turns with no prefill begin with thinking. This turn structure belongs to extended thinking, the deprecated Claude Platform mode with a fixed `budget_tokens` budget, which runs on models including Claude Sonnet 4.6 and Claude Haiku 4.5.